Getting one duplicate-free sequence of Claude Managed Agents session events in Python, even after a dropped connection, takes two beta SDK calls and a set of IDs. The stream opens before the history is listed. Processed history entries come out first, and each ID goes into the set so the live loop can pass over repeats. This generator is the consolidation pattern:

```python
def session_events(client, session_id):
    stream = client.beta.sessions.events.stream(session_id=session_id)
    history = client.beta.sessions.events.list(session_id=session_id)
    seen = set()
    for ev in history:
        if ev.processed_at:
            seen.add(ev.id)
            yield ev
    for ev in stream:
        if ev.id not in seen:
            seen.add(ev.id)
            yield ev
```